The standard vision tier covers every Claude model outside the Claude 4.7 and later group, with Claude Haiku 4.5 as one example. Both of its limits use the same number: 1,568 px on the long edge and 1,568 visual tokens, a visual token being a 28×28-pixel patch. A 2000x1500 px image exceeds these limits and is downsized to 1269x952 px, costing 1,564 tokens. By comparison, the high-resolution tier of Claude 4.7 and later models leaves that image at its original size and uses 3,888 tokens.